**Can a line range narrow a directory listing?**

It cannot. When Claude's text editor tool (`str_replace_based_edit_tool`, type `text_editor_20250728`, Claude Messages API) lists a folder, the call's `input` looks like this:

```json
{"command": "view", "path": "src/"}
```

Line ranges are meant for files. For a file, Claude may ask for the complete contents or name a first and a last line to examine, sent as two integers in one array. That array is `view_range`, an optional parameter of the `view` command, and it takes effect only when `path` refers to a file.